**Is there a way to be notified when somebody turns off our customer-managed encryption key, rather than finding out from failed Claude API calls?**

Organization webhooks cover this, and they are in beta. On the Claude API, an organization with organization webhooks can get an event after someone disables a customer-managed encryption key (CMEK) or removes Anthropic's access to it. It gets another event when the key works again, so you can follow both the loss and the recovery.

Some cases send no event, so silence doesn't prove that the key is healthy. Keep handling errors too: while the key is disabled, Messages API requests in a workspace that uses it return a 400 error with the code `cmek_key_disabled`.